Migrating for the new API version alone did not cover everything in an October 21, 2026 upgrade, because some breaking changes were independent of the API version. Teams that track dependency licenses had a second item to note: Apache 2.0 applied in place of the MIT License. Both points held for the Claude client SDKs and `ant` CLI released that day, for example Java SDK 3.0.0, C# SDK 13.0.0, and `ant` CLI 2.0.0.